Linux and macOS are the operating systems that can host self-hosted workers for Claude Managed Agents (beta), and all workers share one more requirement. The shell must sit at a fixed location, because the worker's `bash` tool starts it by absolute path with no `PATH` lookup. A Mac host therefore ends up using the system Bash 3.2. The required location is `/bin/bash`.